**Going back to an earlier turn at cached cost**

Returning to an earlier point in a Claude Code conversation can reuse a prompt cache entry that already exists. Each turn after that point read through the same opening content and kept its entry from expiring, so it doesn't matter if the target turn happened longer ago than the cache's time to live. Whether you also restore file checkpoints makes no separate difference to the cache. The command that truncates the conversation this way is `/rewind`.